A graduate student is clearing temporary files off a nearly full laptop and finds a firmware image left over from setting up a pocket computer. He wants to know whether deleting it will break the next setup. It will not. In the m5-onboard skill of Anthropic's cwc-makers plugin, the script `fetch_firmware.py` queries the M5Burner manifest API and downloads the appropriate UIFlow 2.0 binary, the firmware that the skill flashes onto M5Stack boards. The file goes into the system temp directory and is cached between runs. The skill states that the cache is safe to clear at any time: when the binary is missing, `fetch_firmware.py` simply downloads it again on the next run, and the Flash stage proceeds with the fresh copy.